**Claude Opus 5.5 as a peer of Claude Fable 5.1 in preserved thinking**

Claude Opus 5.5 runs the same prefix check as Claude Fable 5.1: when a `thinking` block is replayed, the Claude API verifies that the conversation before it is unchanged. Any rule written about Claude Fable 5.1 performing that check applies equally to Claude Opus 5.5, which should be treated as its peer and not as an older model beneath it. The two differ in block compatibility, meaning which models' thinking each one reads and which models read theirs.